**The write-down rule for Claude Code project context**

Claude Code's guideline for project context is to record only two kinds of information. The first kind was never in the repository: a decision the team made in a meeting, a deploy process that one person keeps in their head, or an environment variable that integration tests need. The second kind is in the repository but takes a few minutes of digging, which Claude would otherwise repeat each session. Everything else can be omitted, because Claude begins each task by reading the code and picks up file layout, conventions, the test framework and existing component patterns unaided.